**A contractor set up our recurring agent through Google Cloud, and the contract ends Friday. Does the schedule lapse along with their access?**

It keeps going. On Claude Models on Google Cloud (Anthropic managed), a Claude Managed Agents scheduled deployment (beta) continues to run after its creator's Google Cloud access is revoked. Stopping it takes an action on the deployment itself, either a pause or an archive. In the Python SDK:

```python
client.beta.deployments.pause(deployment.id)
# or, permanently:
client.beta.deployments.archive(deployment.id)
```

Pause suits a job that someone else may take over, because it can be unpaused. Archive is terminal, ending the schedule and leaving the deployment unmodifiable.